**`setup.skip`: true or false for your next Argo CD sync?**

When Argo CD deploys the Claude Enterprise MCP tunnel stack, the chart value `setup.skip` controls the setup component, which stores the stack's certificates. Unless the value is `true`, or you supply your own server certificate, each full sync runs the component. Find your situation in the table.

| Situation | What to do |
| --- | --- |
| You use your own server certificate | The component doesn't run on a full sync |
| A setup token was used, and setup has succeeded once | Sync normally; the component calls no API now, so the token isn't needed |
| Your own certificate authority (CA), first sync finished | Set `setup.skip: true` and sync again |
| Your own CA, routine sync | Leave it `true` |
| Your own CA, replacing that CA | `false` for the sync in the replacement procedure |
| Your own CA, new cluster | `false` for one full sync |
| Your own CA, the Secret that the component created is gone | `false` for one full sync |
| Your own CA, new tunnel ID or domain | `false` for the sync that corrects the wrong value |

Every `false` row ends the same way: after that one full sync, return the value to `true`.

The own-CA rows default to `true` because the component can't test your CA or your domain against the tunnel. If it runs after the CA's Secret or `tunnel.domain` has changed, it can issue the running pods a certificate that the tunnel won't trust.